# Troubleshooting: a provider, proxy, or gateway rejects fields in model calls

**Applies to:** self-hosted Claude Managed Agents servers.

The server adds several fields to model calls, and something between the server and the model may refuse them. Identify the refused field first, because the remedies differ.

**`metadata.user_id` is rejected, and every model call fails.** The server sends this field with the `anthropic` and `foundry` providers, and with `gateway` when `format` is `anthropic-messages`. No setting turns it off, so the provider or proxy has to accept it. You can change its value with `inference.metadata.user_id` (`CMA_INFERENCE__METADATA__USER_ID`), which the startup log prints. Without the setting, the value is the label `cma-server`.

**`fallbacks` or its beta header is rejected.** With the `anthropic` provider, `inference.model_fallback` defaults to `true`, so calls ask for server-side fallback. They carry a `fallbacks` field and the header `anthropic-beta: server-side-fallback-2026-07-01`. A proxy named in `ANTHROPIC_BASE_URL` might refuse either one. When it answers `400` or `422`, the server sends the call again without them.

**Turns fail over `thinking.block_binding`.** The server can send a model's earlier thinking back with each call so that the model keeps its reasoning. `inference.thinking_binding` controls whether calls include the `thinking.block_binding` field and the `thinking-binding-controls-2026-08-01` beta. It applies to `anthropic`, `bedrock`, and `gateway` with `format: anthropic-messages`. The default is `true`, except with `gateway`, where it is `false`. Some refusals don't fail the turn, because the server resends the call without the field and the beta. If turns do fail, turn the setting off:

```yaml
inference:
  thinking_binding: false
```

With the setting off, models that omit thinking text by default lose their earlier reasoning, and no error reports the loss.